**Two organizations, one set of EFS terms**

Some companies use Claude in two roles at once. They serve it to their own customers, and their engineers and analysts also work with it. Enterprise Frontier Safeguards (EFS), currently in beta and available under the company's agreement with Anthropic, can cover both roles on Claude Platform, with each role in a separate organization.

The first is the organization that carries customer traffic. For a company that serves Claude to customers, EFS organization setup is done once rather than repeated, and it has three parts: terms, bucket, and workspaces. The guide titled "Set up your organization" covers that work.

The second is the internal organization, meaning the separate organization reserved for staff use of Claude. It can get EFS under the same EFS terms. Linking it takes a person who is an admin of the customer-traffic organization and of every organization being linked. Someone who administers only the internal organization must ask an admin of both to make the link, even when customers already have EFS. After that, the internal admin can set up EFS in the Claude Console, in a new workspace.

The internal process ends with verification. The company follows "Check your setup," a procedure found in the EFS setup guide, to confirm the outcome.

One limit applies throughout: on Claude Platform, accepting the terms grants EFS access only to organizations that don't process protected health information (PHI). Having a Business Associate Agreement (BAA) with Anthropic leaves that rule in place.